Marcus wrote a check that blocks Claude from pushing to the release branch. Now he plans to squeeze every process under a tight memory ceiling on his Linux server, and he worries that the check could be killed under pressure and let a push through.

Claude Code guards against this. On Linux and WSL, `CLAUDE_CODE_TOOL_MEMORY_LIMIT` sets the cap, and `CLAUDE_CODE_TOOL_MEMORY_CGROUP_EXCLUDE=none` (v2.1.246 or later) extends it to every process kind, hook commands included. Even then, a permission-gating hook, meaning one that can block or change the outcome of an action, is kept outside the cap. So is any MCP server such a hook calls. The reason is exactly Marcus's concern: the kernel killing that hook can't allow the action it was blocking. He doesn't need to list `hooks` as exempt to protect his check.